An application that sends Claude a Messages API request with web search turned on may need to keep one particular site out of reach. The place to say so is the `web_search` tool in that same request, and the same approach works for `web_fetch` when Claude retrieves pages. Excluding hosts is done with the `blocked_domains` field. The opposite goal, confining the tool to named hosts and nothing else, uses `allowed_domains`. Together these fields make up web domain restrictions in the Messages API.